Marisol, a finance director at a large company, has already agreed to spend a set amount with Anthropic. Now the security group wants a new code-scanning tool, and marketing wants to expand a website platform it already pays for. She wonders whether her existing agreement can cover any of this.

It may, if the products are on Claude Marketplace, where Anthropic lists partner tools and services. Anthropic's November 4, 2026 announcement says that eligible enterprise customers can apply a portion of their committed Anthropic spend toward these partner solutions. The result is one commitment used across Claude and partner products.

Two conditions matter for Marisol: her company must be an eligible enterprise customer, and only a portion of the committed spend applies. Both of her cases are the kind Anthropic names, since the arrangement covers buying something new and expanding with a platform already in use.